Marisol builds websites for several small clients, and many times a day she leaves the terminal to look up the GitHub page of whichever project she has open. She would like that page to be one click away while she works in Claude Code.

The Claude Code status line fits this need. It is a customizable bar at the bottom of Claude Code that runs a shell script and displays whatever the script prints, and that output can include a clickable link to her GitHub repository. The script wraps the repository name in OSC 8 escape codes to make it a link. To open it in the browser, Marisol holds Cmd on macOS and clicks. On Windows or Linux the key is Ctrl. She registers the script in `~/.claude/settings.json`:

```json
{
  "statusLine": {
    "type": "command",
    "command": "~/.claude/statusline.sh"
  }
}
```